**A run of Chain 2 in order, with the points where it blocks, refuses or reports a tie**

In Anthropic's Claude for Manufacturing plugin, Chain 2 is the `inspection-to-capa` skill. It has two member skills: `ncr-writeup`, loaded for steps 2 and 3, and `root-cause-capa`, loaded for steps 4 to 7.

**Step 1.** An inspection result or a suspect lot starts the chain.

**Step 2.** Claude writes the nonconformance report (NCR) against the requirement that was violated. If that requirement cannot be located, the chain blocks here. The skill forbids inventing one and calls the block "a complete and honest outcome."

**Step 3 and Gate 1.** The history search runs when the NCR is written. The chain then pauses until a quality owner confirms the finding, the cited requirement, the suspect scope and the containment plan.

**Step 4.** `root-cause-capa` takes over, and tickets, inspection data and production history go onto one timeline. Where the clocks of the sources cannot be aligned, this step refuses to correlate them. The refusal is partial: analysis that does not depend on time goes ahead, and the output says which is which.

**Step 5.** Claude proposes ranked candidate causes. Should two of them have equal support, the skill tells Claude to present both. It counts a stated tie as a real finding, one that names the test that would settle it.

**Step 6.** Claude drafts the 8D, the eight-discipline corrective-action report.

**Step 7 and Gate 2.** The customer pack is produced with a redaction pass, and nothing customer-facing leaves until the redaction diff has been reviewed.